A developer built a coding agent that calls the Claude API in a loop. He believes prompt caching is on, yet the logs show cache reads at zero.

Diagnosing this means reading the loop for two things. The first is whether a cache breakpoint is set at all. The second is whether anything edits, trims or reorders earlier messages, `system` or `tools` between calls. In his agent, candidates would be a helper that drops old tool results or code that rebuilds the tool list in a different order each turn.

He can describe the symptom to the `/claude-api` skill:

```
/claude-api latency-optimize caching isn't working in my agent loop
```

It reads the loop and reports on both checks. If nothing alters the earlier content, it says so. If something does, it names the place and offers `/claude-api preserved-thinking-migration` once.